A research assistant built by Mei, a graduate student, runs for many turns, and its conversation keeps growing. She wrote a function that strips the model's earlier reasoning from the history, and she wonders whether her TypeScript library offers this properly.

Context management is the feature for this. The Anthropic TypeScript SDK (anthropic-sdk-typescript) added context management features together with Claude Sonnet 4.5 in version 0.65.0, released on 2025-09-29. The part Mei needs came a month later: version 0.68.0, released on 2025-10-28, added the ability to clear thinking in context management.

Her project uses 0.65.0, so it supports Claude Sonnet 4.5 and the first context management features, but not clearing thinking. Upgrading to 0.68.0 or later gives her the built-in way to do what her function does by hand.